**Why is there a ceiling on how much I can put into one Claude chat? I still have plenty of usage left.**

That ceiling is a length limit, which is different from a usage limit. Length limits come from Claude's context window, the amount of information Claude can work with in a single chat. The window acts like working memory: it determines how much content Claude can process and remember at once. Usage limits, by contrast, control how much you interact with Claude over a period of time. That is why remaining usage doesn't make a chat roomier. The size of the context window depends on which model you're using.